**The annual meeting packet for a homeowners' association**

Once a year, a neighborhood association's volunteer board needs a slide deck, a budget spreadsheet, editable minutes, and a printable notice. The developer of its management app, which calls `claude-sonnet-5`, is about to research how to teach the model each file format.

Anthropic already provides pre-built Agent Skills for these common document tasks. An Agent Skill is a package of instructions, metadata, and optional resources that extends Claude, and the pre-built set covers four formats:

* PowerPoint, for the deck
* Excel, for the budget
* Word, for the minutes
* PDF, for the notice

The pre-built Skills are available on the Claude API, on claude.ai, and on some cloud platforms. With the Messages API, the app lists each Skill's `type` and `skill_id` in `container.skills` and includes the code execution tool. `claude-sonnet-5` then uses an available Skill automatically when it is relevant.